**Choosing the point at which MCP tool search turns on**

Claude Code 2.1.7 (January 14, 2026) deferred MCP tool descriptions automatically when they exceeded 10% of the context window. Two days later, on January 16, 2026, version 2.1.9 made that auto-enable threshold configurable. The user picked a context window percentage between 0 and 100 and put it in place of N in the syntax `auto:N`, so 5% became `auto:5`.